Months ago, a network engineer at a logistics company added a firewall rule against the Sentry hosts, and crash reports from Claude Desktop stopped leaving the office. Reviewing the logs in December, she sees that recently updated laptops never hit that rule, while the older ones still do.

The explanation is a breaking change in Claude Desktop v18.19841.1 (2026-12-01), recorded under the configuration key `disableEssentialTelemetry`. With that release, crash and error reports started going to `claude.ai` and no longer to Sentry. Blocking the Sentry hosts therefore no longer stops the reports on v18.19841.1, and she cannot count on her rule for the updated machines.

Her fleet is mixed, so the version on each laptop matters. Versions earlier than this release still use the Sentry hosts, which is why the older laptops keep appearing in the firewall log.